Only half the ideas for speeding up a construction site daily log summarizer on the Claude API were tested before the manager called a halt, and she wants to know what a second round might be worth. The report of a measured latency search, a budgeted comparison of many speed changes on an eval, answers that however the search ended. It lists the levers not tried, the configurations (combinations of model, effort and thinking) not run, and the combinations of changes not crossed. Each entry carries its expected size and the cost to test it. The search picks two results, the fastest eligible setup at no more than today's cost per task and the fastest within the cost limit. When the baseline, the current setup, is both of them, the finding is "no changes recommended".